A network engineer at a university library is tracing where a librarian's question travels after she presses Enter in the desktop assistant. He expects a hop through the model maker's servers on the way to the cloud account.

With Claude Desktop on third-party (3P) on Google Cloud's Agent Platform or Amazon Bedrock, that hop doesn't exist. 3P is the mode that sends inference to a provider the organization configures, and here inference requests go directly from the user's machine to the configured regional endpoint. Conversation data goes only to that endpoint, to local disk, and optionally to the organization's configured OpenTelemetry collector.

Optional features add destinations. An SSH remote session host sends and stores its session's conversation, and configured remote MCP servers receive data too. On Google Cloud's Agent Platform, turning on data sharing for a model gives Anthropic access to that model's prompts and responses.